**Worked example: checking a project plan against the AWS Core plugin**

A developer plans an application on AWS and wants to see how much of the plan matches the skills listed for AWS Core, a plugin in the Claude plugin marketplace. The plan has four parts, and each can be compared with the listing.

*Part one: define the infrastructure in code.* The developer intends to use CDK. AWS Core lists skills to author infrastructure-as-code with CDK, and also with CloudFormation, so either choice would be named.

*Part two: the services.* The plan calls for Lambda, API Gateway, and IAM. All three are among the core services the plugin's skills address. The rest of that group is Step Functions, ECS/Fargate, ECR, AWS Blocks, and Amazon Bedrock with Knowledge Bases and Guardrails, any of which the developer could add while staying within the listed services.

*Part three: decide on a database type.* The developer has not yet chosen one. AWS Core includes skills to select databases as well as operate them, spanning relational, key-value, document, wide-column, graph, time-series, and in-memory engines.

*Part four: pick a named service.* Suppose the shortlist is DynamoDB and RDS. Both appear in the listing, which also names Aurora PostgreSQL/MySQL, Aurora DSQL, Oracle Database@AWS, DocumentDB, Keyspaces, Neptune, and Timestream.

Every item in this plan, from CDK through the database shortlist, matches something the AWS Core listing names.